**Which exact calls draw on the Compliance API's delete budget, and is it per key?**

It isn't per key. The delete budget belongs to your parent organization, and it applies on top of the shared limit of 600 requests per minute, so a covered call counts against both.

Two calls are covered, and only in the new projects experience:

```text
DELETE /v1/compliance/apps/projects/{project_id}
DELETE /v1/compliance/apps/chats/files/{claude_file_id}
```

The first counts when the project is in the new projects experience, and the second counts when the file belongs to such a project. Exhausting the budget produces a 429 with `retry-after` set to `1`. Treat that as a minimum wait, and back off exponentially if the 429 repeats.